**Replacing our curve list with `secp384r1` for Claude API traffic**

*I'm tidying our egress proxy ahead of Anthropic's P-384 certificate change. My plan is to delete the other curves and keep just `secp384r1`, since that's the one Claude will use. Sound good?*

Add the curve, but don't delete anything. Turning off your existing TLS versions or curves can break connections, so keep them enabled while you add P-384 support for the Claude API. Check where you make the change, too. On a proxy or gateway, the fix belongs on its outgoing connections. You can enable either TLS 1.3 or the P-384 curve (`secp384r1`) there, and TLS 1.3 is the recommended option because the Claude API will require it in the future. To verify, request `https://code.claude.com/docs` through that proxy.